Before his team adds a new integration to Claude, an IT administrator writes down every action that it exposes. This week the request comes from the onboarding department, which wants its identity verification service available in chat.

The Sumsub integration in the Claude marketplace, which connects to a Sumsub account, lists 18 tools. He copies them in the listing's order:

```
how_to_sumsub
verification_level_list
verification_level_get
questionnaire_list
questionnaire_get
vasp_list
applicant_status_get
applicant_list
applicant_get
applicant_timeline_get
transaction_get
transaction_list
applicant_aml_case_get
applicant_fraud_network_list
applicant_create_individual
applicant_create_company
verification_link_create
feedback
```

Sorting them by name, he counts eight that begin with `applicant_`, two with `verification_level_`, two with `questionnaire_` and two with `transaction_`. The remaining four are `how_to_sumsub`, `vasp_list`, `verification_link_create` and `feedback`.